**Worked example: filing an expense with Claude in Chrome**

Dana uses Claude in Chrome on a Mac with a Pro plan. The extension runs in Google Chrome and lets Claude click, type, and fill out forms on her behalf. She has a photo of a taxi receipt to attach to an expense report, and she wants an invoice saved from a vendor's website.

**Step 1: The image.** Dana gives Claude the receipt photo and writes, "Upload this to the expense report on this page." Image uploads need those two things, the image and a statement of where it goes. The destination could equally be a form attachment or a picture upload.

**Step 2: The sign-in.** The vendor's site requires a login. Dana uses 1Password for Claude, a beta feature on macOS, so Claude can ask 1Password for the login and doesn't have to halt at the sign-in page. She approves the request with biometrics, as she must for each request. Because 1Password fills the credential itself, neither her password nor a one-time code is ever visible to Claude.

**Step 3: The file.** Dana asks Claude to save the invoice. This relies on the `downloads` permission, one of the permissions required to install the extension. It allows Claude to download files from websites and open them when asked to save or work with files within an automated workflow.

One caution covers all three steps. Claude in Chrome is enhanced with safety classifiers but remains risky, and Anthropic asks users to review its guidance on using Claude in Chrome safely before use.